The three-arm protocol's report, for a Claude API preserved-thinking migration, places its figures side by side for each traffic class. It contains three eval scores, token usage and two drop counts. The scores come from the current harness (Arm 1), the current harness with `drop_block` (Arm 2) and the fixed harness with `drop_block` (Arm 3). The drop counts come from Arms 2 and 3, where `drop_block` discards invalidated `thinking` blocks on models such as Claude Fable 5.2.